**Q: How does FRONTEND_AESTHETICS_GUIDE.md decide which kind of background suits which kind of app? Say I'm building a retro game versus something minimal.**

It pairs four contexts with background patterns. The mapping is in the `<use_creative_backgrounds>` block of the guide, in Anthropic's archived repository `anthropics/riv2025-long-horizon-coding-agent-demo`:

- Retro/Gaming: animated grids, scan lines, neon glows
- Tech/Cyber: circuit patterns, data streams, matrix effects
- Nature/Organic: particle effects, flowing shapes
- Minimal: subtle gradients, breathing effects

For the retro game, the guide points Claude toward animated grids, scan lines and neon glows. For the minimal app, it points toward subtle gradients and breathing effects.